Spreadsheets, slide decks, documents and PDFs from an agent on Claude Managed Agents are handled by four Anthropic skills: `xlsx`, `pptx`, `docx` and `pdf`. Plain reports in Markdown, text or JSON take the default route, landing in `/mnt/session/outputs/` for retrieval with the Files API. The choice follows from the founder's reply to "What artifact comes out, and where does it need to land?", which is Q4, titled "Outputs", in the interview guide of the launch-your-agent skill (anthropics/launch-your-agent).